**Exam questions with model answers: Compliance API pagination**

**1. A client lists groups through Anthropic's Compliance API and sends `after_id`. What should it send?**
Groups use page tokens. The client takes `next_page` from one response, passes it as `page` in the next request, and stops according to `has_more`. Organizations, projects, project attachments, users, roles, role permissions, and group members work the same way, and each endpoint has its own sort order.

**2. How many pages does a Compliance API file download take?**
The question does not apply. Files have no pagination and are retrieved individually by ID.

**3. Describe forward and backward movement in the Activity Feed (`GET /v1/compliance/activities`).**
The feed uses cursors. Supplying `last_id` as `after_id` fetches the next page, which holds older activities. Supplying `first_id` as `before_id` returns to the previous page. A request may carry only one of the two parameters.

**4. An Activity Feed request with `limit=50` returns 31 activities. Is the walk finished?**
The count does not settle it. Short pages can occur while `has_more` is `true`, so the walk is finished only if `has_more` is `false`.

**5. Which paginated endpoints omit `has_more`?**
The session endpoints, both local and remote, omit it. They use `page` and `next_page`, and a `null` in `next_page` is the stop signal. Sessions appear newest first, and session messages appear oldest first by default.

**6. May a client extract a timestamp or offset from `next_page` or `last_id`?**
No. Both are opaque strings to be passed back unchanged. Their internal format is not stable, so parsing logic will break without notice.